Enterprise-managed authorization for Claude's MCP connectors supports Datadog, Notion, Slack, Asana, Atlassian, Canva, Figma, Granola, Linear, and Supabase. That is the list Anthropic gave in the Claude changelog entry announcing general availability. The feature lets admins provision these connectors through their organization's identity provider.